**Q: We use another version control system alongside Git. Can a personal Claude Code plugin take over detection and diffs when sec-default is on?**

Only where nobody else answered. For `vcs.detect` and `vcs.diff`, sec-default asks past the user tier (a person's installed plugins) first. A working copy or diff answered by the organization's tiers, the built-ins or the engine stands, and for a diff their own `unknown` stands too. A system beside or inside Git therefore needs an organization's plugin, and a person's plugin cannot drop the Git status block. One effect remains: a person's plugin claiming the folder a session starts in drops the shell tools' commit and pull-request steps for the whole session. Git's safety cautions stay in every folder.